**Why a storage detach also touches review settings**

Anthropic might turn down a request that pulls a workspace's Sealed Safety Data off your Amazon S3 bucket while Anthropic Human Review stays disabled. For that reason, the Admin API detach for Enterprise Frontier Safeguards (EFS), a beta feature, changes two things together: the storage type and the review state. In Python, both go into `inference_data_privacy` on `client.beta.organization.workspaces.update`, sent with the `efs-2026-10-01` beta. Be aware that running it turns Anthropic Human Review back on.

```python
client = anthropic.Anthropic()

workspace = client.beta.organization.workspaces.update(
    "wrkspc_01JwQvzr7rXLA5AGx3HKfFUJ",
    inference_data_privacy={
        "safeguards_storage": {"type": "internal"},
        "human_review": {"type": "enabled"},
    },
    betas=["efs-2026-10-01"],
)

privacy = workspace.inference_data_privacy
if privacy and privacy.safeguards_storage:
    print(f"safeguards_storage: {privacy.safeguards_storage.type}")
```